**`CLAUDE_CODE_DISABLE_DEFERRED_TOOL_RESUME`**

`CLAUDE_CODE_DISABLE_DEFERRED_TOOL_RESUME` is an environment variable added in version 2.1.328 of Claude Code, Anthropic's agentic coding tool. It concerns tool calls that a hook deferred. The variable lets a host stop `claude -p --resume` and `--continue` from running such a deferred tool call when they pick a session back up.